An estimator can weigh a caveat but cannot weigh a bare promise, so a check of shop load against a delivery date needs to show its own coverage. One example is a check that saw machine hours but had no view of labour availability, a gap that should be stated in the report. Anthropic's Claude for Manufacturing plugin gives Claude this instruction in the `date-and-load.md` file of its `quote-build` skill.